Who can still change the plugins or domains available to Claude in a Slack channel once many manual changes are refused? Organization owners and Claude Tag admins can, in claude.ai, and some other people can make limited changes. Plugins and domains, along with instructions, repositories, and credentials, are held in Claude Tag Bundles. Creating a Bundle and editing its contents both stay allowed for owners and admins under Claude Tag read-only mode, whose rules come with the Claude Tag API (beta, limited to Claude Enterprise organizations).